**Q: We're on Claude Platform on AWS. Can I paste the Claude Managed Agents quickstart examples as they are?**

Expect to adapt them. The quickstart examples for the Claude Managed Agents beta are written for the Claude API, and their first step is a Claude Console account, which you sign up for at https://platform.claude.com/ (or sign in to, if you already have one).

On Claude Platform on AWS, you follow that platform's own setup steps instead, read its guidance on making requests, and adjust the examples to match. The same applies to Claude Models on Google Cloud (Anthropic managed): use its setup steps and its guidance on making requests, then adapt the example code.